Printing the `request-id` header next to Claude's reply requires both the HTTP metadata and the message from a single call. In the Anthropic Python SDK, the header comes from `response.headers.get("request-id")` and the message comes from `response.parse()`, which yields what a plain `messages.create()` call returns. The `response` object is obtained by routing the call through `.with_raw_response`, a property of resources such as `client.messages` and of the client itself.

```python
from anthropic import Anthropic

client = Anthropic()

response = client.messages.with_raw_response.create(
    max_tokens=1024,
    messages=[{"role": "user", "content": "Write a haiku about rain."}],
    model="claude-opus-5-6",
)
message = response.parse()
print(response.headers.get("request-id"), message.content)
```